Five levels are available for steering thinking on Claude Sonnet 5.6: `"max"`, `"xhigh"`, `"high"`, `"medium"` and `"low"`. A Python project that passed `thinking={"type": "enabled", "budget_tokens": 10000}` with `max_tokens=16000` to `claude-sonnet-4-6` picks one of them in place of the number, because Sonnet 5.6 rejects budgets with a 400 error. The resulting Messages API request looks like this:

```python
client.messages.create(
    model="claude-sonnet-5-6",
    max_tokens=16000,
    thinking={"type": "adaptive"},
    output_config={"effort": "medium"},  # or "max", "xhigh", "high", "low"
    messages=[{"role": "user", "content": "..."}],
)
```

The level goes in the `effort` key of the `output_config` argument.